Three attempts to move a stalled Claude Managed Agents (beta) session all go nowhere: a message redirecting the agent returns HTTP 400, a follow-up graded goal returns 400 as well, and an interrupt is accepted while the goal stays in force. This pattern identifies a session paused at its budget, the `budget_reached` state. Only settle events are taken there. Both `user.message` steering and a chained `user.define_outcome` are refused, whereas `user.interrupt` is accepted and ignored, so the outcome (the rubric-graded goal) is still active afterward.